A podcast producer named Ife has three jobs for one agent session: clean a transcript, write show notes, then draft a newsletter, each with its own checklist. Can she queue all three at once, and can she nudge the agent partway through?

In Claude Managed Agents, a checklist-graded job is an outcome, and a session runs only one outcome at a time. Outcomes can be chained, though. Ife waits for the prior outcome's terminal event and then sends a new `user.define_outcome` for the next job.

Nudging remains possible, because outcome sessions still accept `user.message` steering. If she remembers a guest's correct spelling midway, she can send it as a message. Stopping the agent has a visible effect on grading: `user.interrupt` marks the current evaluation `interrupted`.